**Incident review: the spend alert that reported zero**

*What happened.* A Claude Console organization ran an hourly alert against `GET /v1/organizations/analytics/cost`, part of the beta Usage and Cost Analytics API. It asked for the previous hour, received an empty `data` list and logged "no spend" while a runaway job was consuming tokens.

*Why the list was empty.* Analytics data usually lands within 4 hours and can take up to 24. Nothing had arrived for any part of that hour, and the response said so with `data_refreshed_at: null`. That field normally marks the point where complete data ends, and the alert never read it. An empty list has a second innocent cause as well: an unknown ID or a misspelled `models[]` value in a filter matches nothing and raises no error. The team checked its filters and ruled that out.

*A rejected fix.* One proposal was to switch to the legacy `GET /v1/organizations/cost_report`. That report is daily and ends at the last UTC midnight, so it holds nothing about today. Same-day dollars exist only on `/analytics/cost`, and only up to its `data_refreshed_at`.

*Changes made.*

1. The fast alert now watches tokens through the legacy `GET /v1/organizations/usage_report/messages` with `bucket_width=1h`. It trails by roughly 30 minutes, and each bucket shows up only once it has ended. `1m` also works for today's tokens, whereas `1d` would stop at the last UTC midnight.
2. The dollar check treats `data_refreshed_at: null` as "unknown".
3. Stored figures use an `ending_at` no later than a `data_refreshed_at` already observed, which keeps the results stable.